Fatima is testing a client that asks a server for live change updates. After sending the request she sees nothing for a while, and she cannot tell whether the server accepted it or simply has no changes to report. She also needs to know which incoming messages belong to the feed.

The Subscribe and Notify pattern in the Model Context Protocol (MCP) specification, revision 2026-07-28, gives her markers for both questions. The sequence is:

1. The client sends `subscriptions/listen`.
2. The server sends `notifications/subscriptions/acknowledged`.
3. The stream stays open.
4. The server sends `notifications/*` messages tagged with a `subscriptionId`.

Fatima makes her test wait for `notifications/subscriptions/acknowledged` before it expects any updates, and she reads the `subscriptionId` tag on later notifications to associate them with the subscription.